Before festival season, a ticketing company wants to freeze the seating-chart instructions that its Claude API backend uses, and the developer needs to know what value to send and where to find it.

The instructions are a custom Agent Skill, an uploaded folder that Claude uses through the code execution tool. Freezing it means pinning a version ID in the `container` value of the Messages request. In Python:

```python
container = {
    "skills": [
        {
            "type": "custom",
            "skill_id": "skill_01AbCdEfGhIjKlMnOpQrStUv",
            "version": "skver_01AbCdEfGhIjKlMnOpQrStUv",
        }
    ]
}
```

Two places supply the version ID: the response returned when a version is created, and the List Skill Versions API for versions that already exist. Whichever is used, the ID is always a string. If the developer stores it in a JSON or YAML deployment file, it needs quotes, including when the value looks numeric.